A service account whose membership in the default workspace is implicit cannot have its role changed by an update call in the Claude API. The way to give that membership a role is to add the service account explicitly with `POST /workspaces/{workspace_id}/service_accounts`. The reason is a limit of the beta endpoint Update Service Account Workspace Member (`POST /v1/organizations/workspaces/{workspace_id}/service_accounts/{service_account_id}`), which can update explicit memberships and nothing else.